Everyone on a design agency's production team says they are stretched too thin, but the studio manager has only impressions to bring to next quarter's planning meeting. He needs figures that show how much work the team is carrying and how busy it is likely to be.

The `capacity-plan` skill, part of the Operations plugin in the Claude plugin marketplace, addresses this problem. It plans resource capacity by two means: workload analysis and utilization forecasting. Its description lists situations for using it, including heading into quarterly planning and the moment when "the team feels overallocated and you need the numbers". The manager is in both at once.

With the Operations plugin added to Claude, he can start from the plugin's own capacity planning example: "Analyze our current team utilization and forecast hiring needs for Q3".